What to do with a leftover streaming flag on a structured-output parse call depends on its value. In a project moving to the `anthropic` Python SDK 1.x, a flag set to `False` is just removed. A flag set to `True` never produced a stream even on 0.x, and the streaming helper `client.messages.stream()` is the route for that case. Either way it cannot stay, because neither `messages.parse()` nor `beta.messages.parse()` takes a `stream` argument in 1.x.